**Q: I'm totally new to writing prompts for Claude. Were there any tutorials recommended for learning this?**

Two were recommended for learning prompt engineering with Claude, according to an evaluation answer in the Claude Cookbook "Retrieval augmented generation" guide, published July 2, 2024. The first was the GitHub prompting tutorial, described as example-filled. The second was the Google Sheets prompting tutorial, described as a lighter-weight version.

Going by those descriptions, the GitHub tutorial suits someone who wants plenty of examples, while the Google Sheets tutorial suits someone who wants the lighter option. The reference answer and the RAG pipeline's generated answer named the same pair of tutorials. The recommendation reflects the Claude Documentation that the July 2024 guide used as its knowledge base.